**Q: Which Admin API features are off-limits if we only have a Claude Console organization?**

Seven sets of endpoints belong to Claude Enterprise (claude.ai) organizations alone, and a Claude Console (Claude Platform) organization cannot use them:

- Groups
- Custom roles, which are read-only even for Claude Enterprise
- Plugins
- Project tags, in beta
- Claude Tag, in beta
- Claude Academy enrollments, which are also unavailable to Claude Enterprise organizations with HIPAA readiness enabled
- Spend limits

Sharing the base path `https://api.anthropic.com/v1/organizations/` doesn't change this, since each organization type has its own subset of the API and its own kind of Admin API key. Your Console organization still has members, invites, the IP allowlist (beta), the Usage and Cost Analytics API, workspaces, API keys and rate limits.